**Four HTTP names exported by `anthropic` itself**

`anthropic.Timeout` and the three client classes `anthropic.DefaultHttpxClient`, `anthropic.DefaultAsyncHttpxClient` and `anthropic.DefaultAioHttpClient` are re-exports, meaning they are imported from the `anthropic` Python SDK's own package. All four are unchanged from 0.x, and in 1.x they are already based on `httpx2`, the SDK's HTTP library. They are the preferred choice wherever using them lets a module drop its HTTP library import altogether.

```python
import anthropic

client = anthropic.Anthropic(
    timeout=anthropic.Timeout(60.0, connect=5.0),
    http_client=anthropic.DefaultHttpxClient(proxy="http://proxy.example"),
)
```